The dcf-model skill in Anthropic's anthropics/financial-services repository identifies five common errors in the cash flow projections of a discounted cash flow (DCF) model. They are basing operating expenses on gross profit instead of revenue, setting D&A (depreciation and amortization) and CapEx (capital expenditure) percentages that are misaligned with the business model, calculating working capital changes improperly, using tax rates that are inconsistent between years, and making errors in NOPAT (net operating profit after tax).